`platform`, `egress.clusterCIDRs`, and `egress.cmaServer.public` are the settings without which the `cma-sandboxes` Helm chart for Claude Managed Agents (beta) won't install. `platform` is `gke`, `eks`, or `generic` for any other cluster. `egress.clusterCIDRs` lists your addresses that sandboxes must not reach; private ranges are already blocked. `public: true` states that the Claude API has a public address.

```yaml
platform: eks
egress:
  clusterCIDRs:
    - 203.0.113.10/32     # your cluster's Kubernetes API endpoint
  cmaServer:
    public: true
```

The install guide on GitHub says when `egress.clusterIsPrivate: true` replaces `egress.clusterCIDRs`.